Beginners in a C# language-learning app look up words through Claude and a dictionary tool. The developer wants to run the lookup personally and then ask for a simple explanation. In the C# SDK's tool runner for the Claude API (beta), that means taking over message history: supplying the turn that the runner would otherwise append. On a `tool_use` turn, with `message` as the yielded response and `toolUseBlock` as its tool call:

```csharp
var toolResult = new BetaToolResultBlockParam(toolUseBlock.ID)
{
    Content = await dictionaryTool.ExecuteAsync(toolUseBlock, default),
};

runner.PushMessages(
    new BetaAssistantMessageParam
    {
        Content = new BetaMessageContentParam(
            JsonSerializer.SerializeToElement(
                message.Content.Select(block => block.Json).ToArray()
            )
        ),
    },
    new BetaUserMessageParam { Content = new List<BetaContentBlockParam> { toolResult } },
    new BetaUserMessageParam { Content = "Explain it in simple words." }
);
```

The three messages go in order: the assistant turn rebuilt from each block's JSON, the tool result, and the follow-up. `PushMessages()` disables the automatic append and tool execution for this turn, so the first two are required for progress.